While updating his team's deployment scripts, Kwame refused one change that Claude Code proposed. When the turn finished he stepped through the list of edits, saw the refused change among them, and worried that it had gone through anyway.

Its presence in the list doesn't mean it was applied. Replay Theater, the Claude Code mod he was using, records each edit at the moment the tool is called. It listens on `tool.call` and always passes the call on with `next(e)`, never blocking, changing or delaying an edit. Because the record is made at call time, an edit that the user then denies still shows in the replay, and so does an edit that fails.

Kwame should read the replay as the edits that were called during the turn, and open the script itself to confirm what it now contains.